Later `user` turns are where new images enter a multi-turn Claude API conversation, added as `image` content blocks just as in the first turn. Claude has access to every image from the earlier turns. A follow-up such as "Are these similar to the first two?" therefore works without putting the first two images into the new turn's content a second time.